**Moving a workspace over to a newly created key**

*We reorganized our cloud accounts and made a fresh encryption key in the new one. Pointing our existing Claude workspace at it returns this. Is it a permissions problem with the new key?*

```text
This workspace already has a different external key attached.
```

No, the message is about the workspace. It already has a customer-managed encryption key (CMEK), a key that you hold in your own key management service, and a workspace's key can't be replaced. Adjusting grants on the new key won't change that result. To use the new key, create a new workspace for it. That workspace has to retain data, because a CMEK key can only be attached to a workspace that does.